Tournament season is back, and an esports statistics site wants its agent to resume crunching match logs in bulk. The draft change flips a single value from off to on and assumes that the rest of the stored setup carries over.

With Claude Managed Agents (beta), that assumption is wrong. Updates to an agent's `multiagent_20261001` block normally merge level by level, but a member sent through `agents.update()` with a `type` other than the stored one is replaced whole. Moving `workflows` (dynamic workflows, the many-agent runs the agent starts) from `disabled` to `enabled` is such a change.

Sent alone, this value becomes the entire member:

```json
{"type": "enabled"}
```

The same update therefore has to carry that member's `inline_agents` and `predefined_agents` alongside the new `type`.